**Q: My root shows `CA:TRUE`, so extension-wise I'm done for a Claude Enterprise MCP tunnel, right?**

Not necessarily. `CA:TRUE` is only part of what an MCP tunnel in Claude Enterprise expects from a certificate authority (CA) certificate that you bring. Three extensions need checking:

- `BasicConstraints` has to say `CA:TRUE` and also be marked critical.
- `KeyUsage` has to include `keyCertSign`.
- `SubjectKeyIdentifier` has to be present.

The last one also affects server certificates that you issue, because their `AuthorityKeyIdentifier` must match the CA's `SubjectKeyIdentifier`. Inspect these extensions yourself, since a successful upload doesn't prove that the CA meets every requirement.